Someone who manages deals in GoHighLevel may want Claude to lay them out on a board, point out which ones are stuck and suggest what to do next on each. The same person may also want deals moved, updated or closed, but only once they have approved the exact change. The Claude plugin marketplace on claude.com lists a MakeBox plugin for this work, named Sales Pipeline for GoHighLevel.